**Reading a `thread_fingerprint_mismatch` error**

A `thread_fingerprint_mismatch` response (status 400) reports that a request on a message thread disagrees with what the Claude API stored for that thread. Message threads are a beta Messages API feature, and their fixed fields are request fields whose values have to stay constant from turn to turn. The error message lists which fields differ. Two fixes exist: restore those fields to the stored values, or, if the new value is wanted, begin another thread that uses it.